**Building a spend dashboard for Claude Managed Agents. Where do I read what a session has consumed, and do I add up the values from each fetch?**

Read the session's `usage` object, and don't sum across fetches, because it is already cumulative. It contains:

- token counts
- `server_tool_use`, with request counts for web search and web fetch
- `list_cost`, the consumption priced at public list rates
- `active_seconds`, the time during which at least one thread was running

Take care with `list_cost`. Its shape is `{amount, currency}`, and `amount` is an integer string in minor units, meaning cents. An amount of `"1875"` is 1,875 cents, or $18.75. Parse the string to a number and divide by 100 before you display it.